Feature-flag fetching affects whether Claude Code shows `/ship`, its command for opening pull requests: a session that skips fetching can lack the command. On a third-party provider or in a Claude apps gateway session, `/ship` requires Claude Code v2.1.331 or later. In any other session, unset any variable that turns fetching off. `DISABLE_TELEMETRY` is one such variable:

```bash
unset DISABLE_TELEMETRY
```